BWG Global Research's plugin for Claude supports three activities, as its Claude Marketplace listing describes them. Users can search the Library, which is BWG's research collection. They can view BWG's upcoming research schedule, and they can get themselves added to upcoming forums. The listing attaches a condition to this access: it is based on subscription entitlements, so what a user can reach depends on the subscription.